Several rounds of tool results may pass before a `code_execution` result block shows up in the Claude Messages API, because that block arrives only when the code finishes. Meanwhile the running code pauses to call your client tools, and each such `tool_use` block identifies the calling `code_execution` block in `caller`. Replying with a user message of `tool_result` blocks alone, plus the `id` found in the response's `container` field, resumes execution rather than starting a deferred tool. This behavior belongs to programmatic tool calling.